Lowering effort, tightening a budget, choosing a different Claude model and adopting a multi-model architecture have something in common on the Claude API: the saving is paid for in intelligence. Every one of these moves alters what the model is able to do, and going too far degrades the output. A project holds them back until it has applied the measures that cut spend with no quality loss, such as prompt caching and batch processing. These four later moves are called tradeoffs.